**I don't recognize this token. Does that make it "unknown"?**

*New Owner here. On our Claude Enterprise MCP tunnel's page there's a token that I didn't create, and I'm ready to call it a breach.*

Your not recognizing it isn't enough. In the tunnel check, a certificate or token is unknown only when two things are true at once: no cluster or host uses it, and no Owner recognizes it. Ask the engineer who runs the tunnel stack whether any cluster or host uses the token, and ask the other Owners, including the Primary Owner, whether it's theirs. If either turns up a match, it isn't unknown. If both come back empty, it is, and you respond to a compromised tunnel.